The sox-testing skill in Anthropic's Finance & Accounting plugin sorts SOX controls into three types. An automated control is enforced by a system and involves no manual intervention. A manual control is performed by personnel, who apply judgment. An IT-dependent manual control is a manual control that relies on system-generated data. The type is recorded for each control in the skill's control matrix and again in its testing workpaper.